The Scalable Capital plugin for Claude lists tools for orders and for portfolio groups. Its order-related tools include:

```
cancel_order
get_trade_request_status
list_order_venues
```

Its portfolio group tools include:

```
create_portfolio_group
add_portfolio_group_holdings
get_portfolio_group
list_portfolio_groups
```

The plugin appears in the Claude marketplace on claude.com, where its listing says users can manage portfolio groups and prepare supported buy and sell orders, each confirmed in chat and approved in the Scalable App.